**Limiting a TRES report to a period**

Someone who asks for a TRES Finance ledger covering "Q1 2025" needs that phrase turned into ISO 8601 bounds: a lower bound of `2025-01-01T00:00:00Z` and an upper bound of `2025-03-31T23:59:59Z`. A whole year such as "2025" runs from `2025-01-01T00:00:00Z` to `2025-12-31T23:59:59Z`. According to the tres-report-create skill in the TRES Finance plugin, date ranges like these apply to LEDGER and AUDIT_LOG reports and are passed as `timestamp_Gte` (lower) and `timestamp_Lte` (upper).